A contractor's last day at a software firm is Friday. The help desk technician handling the exit disables him in the company's login system and wonders whether the issue tracker he reached through Claude needs separate attention.

If that connector uses IdP-managed auth, the generally available option of Enterprise-managed auth on Claude's Team and Enterprise plans, the identity provider (IdP) is what signs users into the connector. Deprovisioning someone in the identity provider removes their connector access at the same time. There is one limit: existing sessions end when the connector's access token expires or is revoked. A session the contractor already has can therefore continue until then. Token lifetimes and lifecycle are managed by the connected authorization server and the identity provider, so the technician looks there for expiry and revocation.